`rbac_role_permission_added` is a Claude Compliance API activity, listed by `GET /v1/compliance/activities`, that records a permission being added to an RBAC (role-based access control) custom role. It has four string fields: `role_id`, `action` (the action permitted on the resource), `resource_id` (the ID of the resource) and `resource_type` (the type of resource the permission applies to). A request records one activity per permission it asks to add, including any the role already had, so a retry still leaves a complete audit record.